# Questions about updating Claude Desktop on third-party (3P) on managed Macs

**We installed a new version while people had the app open. What might they see?**

On macOS, Claude Desktop can display a **Claude keeps crashing** screen in that situation. Users should choose **Restart Claude**, which reopens the app on the new version. They should not choose **Reload**.

**The screen suggests a reinstall or Disable Hardware Acceleration. Should users start there?**

No. Those two steps are for the case where the screen appears again after the restart, and only for that case.

**Will our endpoint security rule still work after the update?**

That depends on what the rule matches. Chats, tasks, and Code sessions run through a signed binary called the agent helper, and its path includes a `<build-id>` folder. The folder's 12-character name is different in each build of the helper. An allow rule based on signing identity survives version updates, which is why it is recommended over a rule based on the path.

**What is the helper's signing identity on macOS?**

The helper is notarized and signed with a Developer ID. Its Team ID is `Q6L2SF6YDW`, which belongs to Anthropic PBC, and its Signing ID is `com.anthropic.claude-code`.

**We use Santa. Which rule type should we create?**

Create an allow rule of type `TEAMID` with the value `Q6L2SF6YDW`. It applies to the current helper and keeps applying as new versions arrive.